**Q: With the TypeScript Agent SDK's `Workflow` tool, what separates `name` from `scriptPath`? A call using `scriptPath` just failed in my locked-down session.**

`name` picks a built-in workflow or one saved in `.claude/workflows/`, and it is resolved to a script. `scriptPath` points to a workflow script file on disk, for example the `scriptPath` that a previous run returned. When several are supplied, `scriptPath` takes precedence over both `script` (inline script text) and `name`.

Check your session's tool list for the failure. Claude Code rejects `scriptPath` with an error when the session's tools don't include `Read`. The `Workflow` tool itself, which runs scripts that orchestrate subagents, requires Agent SDK v0.3.149 or later.